**Q: Trimming our container image for an app that calls Claude in Microsoft Foundry. Safe to drop the Azure CLI?**

It depends on where your tokens come from. The Azure CLI is an optional prerequisite for Claude in Microsoft Foundry. Its job is to get Microsoft Entra ID tokens with this command:

```bash
az account get-access-token
```

If nothing in your app obtains tokens from the CLI, the prerequisites don't call for it. The exception is Ruby with Entra ID authentication. In the Ruby SDK you pass the client a token provider, and Anthropic's example provider for Microsoft Entra authentication gets its tokens from the Azure CLI. Keep the Azure CLI installed if your Ruby app uses that provider.